**We switched from spiffe-helper to fetching Idira SWA tokens in code, kept the same Claude federation rule, and now exchanges fail with `match_subject_prefix`. Why would the rule stop matching?**

Your workload's SPIFFE ID can differ from spiffe-helper's, so a rule written for one may not match the other. To fix it, look at the `sub` claim of the JWT-SVID, the short-lived token that Idira Secure Workload Access issues and that Workload Identity Federation exchanges for an Anthropic access token. If `sub` is the SPIFFE ID of your workload or of its spiffe-helper, update the rule's `subject_prefix` to match that value. That condition comes first: confirm the ID belongs to your workload or its helper before you edit the rule.